For months, a freelance illustrator has logged his meals in a nutrition app. Every time he opens a chat with Claude about food, he finds himself retyping what he ate last week and what his coach suggested, and he would rather not start from zero again.

If the app is Alma, the AI nutrition coach, its Claude marketplace listing addresses this directly. According to the listing, connecting Alma to Claude brings the user's full nutrition context along. Four kinds of information come with it: meals logged, nutrient gaps, trends in the Alma Score, and coaching history. The listing's tagline puts it as "Your nutrition data, inside every Claude conversation." The illustrator would make the connection by adding Alma to Claude from that listing.